Mateo runs a small tour agency and is writing a server that offers activity listings to an AI trip planner. He started by creating a separate address for every city and category pair, and the list became unmanageable. The Model Context Protocol (MCP) gives resources, its read-only context data, two discovery patterns.

Direct resources are fixed URIs pointing to specific data. For example, `calendar://events/2027-06` returns calendar availability for June 2027. Resource templates are parameterized URIs for flexible queries. One template, `travel://activities/{city}/{category}`, returns activities by city and category, so `travel://activities/Barcelona/museums` returns all museums in Barcelona.

Mateo keeps a direct resource for a single known item like one month's calendar and replaces his hand-built list of combinations with the template. Clients find the first kind through `resources/list` and the second through `resources/templates/list`.